Halfway through a chat about venue options, Claude handed the search to a helper and returned with a shortlist. A film production company's developer wants to show location scouts which sites the helper consulted, but the chat export jumps from handoff to answer.

The helper is a subagent, to which Claude delegates work in a session in the cloud. For Claude Enterprise organizations, the Compliance API's Get chat messages includes the delegation, its result, and the files and artifacts the subagent creates or sends. The subagent's other tool calls, connector and web calls among them, are in the remote session transcript.

Two limits shape the display. The transcript doesn't mark those calls as a subagent's, so it won't label them for the scouts. Calls made inside a skill, or inside another subagent that the subagent runs, are not always returned.